An organization that wants its third-party (3P) Claude Desktop deployment to run inference on Google Cloud with Anthropic managing it fills in three keys. `inferenceProvider` takes `anthropicGoogleCloud`, and `inferenceAnthropicGoogleCloudProjectId` and `inferenceAnthropicGoogleCloudWorkspaceId` are set alongside it. The option arrived on 2026-12-10 in v19.9903.0 under the name Claude Models on Google Cloud (Anthropic managed).